A wedding planner gives Claude Cowork a task that involves several venue websites. She has been flipping between windows and pasting page text into the conversation by hand.

Claude Cowork has a browser built into the Claude Desktop app that removes the copying. When a Cowork task involves a website, this built-in browser opens in the side panel next to the task. Claude opens sites, reads pages, clicks, types and fills forms there while she watches, and she doesn't need to switch windows. Links in the task transcript open in the same panel.

The built-in browser is rolling out gradually to Claude Desktop for macOS, Windows and Linux (beta) on Pro, Max and Team plans, and on Enterprise plans where an owner has enabled it. Claude Desktop has to be open and online for Claude to use it.